Until a connection to an inference provider is saved, the other Claude Desktop 3P settings pages in the Enterprise Admin Console can't be saved. An administrator sets the connection either by importing an existing configuration file or by picking the provider and the way users authenticate to it, then clicking **Save changes**. To get there, sign in at claude.ai, switch to the new organization, and follow **Organization settings > Desktop 3P > Connection**.